# Pre-launch checklist for a self-hosted browser agent on Claude

Use this list before running the browser toolset, a beta class in the Claude Python and TypeScript SDKs through which Claude navigates and interacts with webpages.

**The container or VM**
- [ ] Each session gets one of its own, dedicated to the browser and holding minimal privileges.
- [ ] The browser's user is not root.
- [ ] The root filesystem is read-only, if the browser permits that.
- [ ] The only host mounts are the upload and download directories you configured, if there are any.
- [ ] No other tool that Claude can call shares the filesystem.

**The browser's identity**
- [ ] The environment contains no credentials.
- [ ] The profile is fresh.
- [ ] The profile is signed in to no account whose data or actions you would withhold from Claude. The `javascript_exec` member, which runs script in a page, acts with that page's cookies, storage, and signed-in sessions.

**The calling process**
- [ ] Code that calls the Claude API runs outside the browser's container, since the API key and the conversation live in it.
- [ ] The browser is handled as remote. The tool runner and `tool_result` (`toolResult` in TypeScript) execute the toolset in the calling process, which leaves the toolset and the browser on separate filesystems.

**Data coming back**
- [ ] Page text and screenshots are treated as untrusted.
- [ ] The less obvious channels are too: console entries, network entries, tab titles, and the names of downloads.